`switch apierr.StatusCode` is the last of four steps that follow a `client.Messages.New` call in the Claude API Go SDK. Before it come a check for `err != nil`, the declaration `var apierr *anthropic.Error`, and the unwrap `errors.As(err, &apierr)`. The switch holds cases such as `404` and `429` along with a `default`.

```go
_, err := client.Messages.New(ctx, params)
if err != nil {
    var apierr *anthropic.Error
    if errors.As(err, &apierr) {
        switch apierr.StatusCode {
        case 404:
            // bad model ID / resource
        case 429:
            // back off and retry
        default:
            // other API error
        }
    } else {
        // transport-level error
    }
}
```